**Finding the roles an organization has defined**

To see which roles exist on one organization, use a Compliance Access Key with `read:compliance_org_data` and page through the results with `limit` and `page`, just as you would when listing organization users. Each record gives an `rbac_role_...` `id`, a `name`, a `description`, and `created_at` and `updated_at` timestamps, among its fields. The Claude Compliance API names this List Compliance Roles, at `GET /v1/compliance/organizations/{org_uuid}/roles`. When you already hold a role ID, the same scope lets you fetch that role through Get Compliance Role.